**Decision guide: which skill fixes a weak Instagram draft?**

Instagram Posts Skills - Automations.app, a plugin in the Claude marketplace on claude.com, includes skills that can work on an existing static Instagram post. The questions below match common problems to three of them, using what the plugin's listing says each skill does.

**Do the slides fail to build toward anything?**
Choose `instagram-carousel-storyboard`. It revises a static-image carousel (a multi-slide post) and can also plan one from the start. It addresses sequence, slide-by-slide copy, the visual system, continuity, payoff and a clear next step.

**Is the trouble in the caption?**
Choose `instagram-caption-cta`. This skill improves an existing static-feed caption or drafts a new one. A flat opening falls under its aim of an effective first line, and a dense block of text falls under a readable body. It also supplies appropriate hashtag suggestions, a truthful call to action (CTA), meaning the request made of the reader, and a matched destination.

**Does the post sound wrong for the brand or the audience?**
Choose `instagram-brand-voice-localization`. It adapts static post text and graphics alike. The targets are a documented brand voice, the audience's language, regional context, reading direction and cultural nuances.

**Telling close cases apart**

- Wording on the slides belongs to the storyboard skill's slide-by-slide copy, while wording in the caption belongs to the caption skill.
- A carousel that lacks a clear next step points to the storyboard skill, and a caption whose CTA overstates points to the caption skill.
- A post moving to another language or region points to the localization skill.